For a fitness coaching app, a developer packages workout-planning instructions for Claude and labels them `Workout_Plan Builder`, copying the title from her product spec. The package is an Agent Skill, and the label goes in the `name` field of the YAML frontmatter in `SKILL.md`. Her label breaks that field's validation rules in three ways: it has capitals, an underscore and a space.

A Skill's `name` may contain only lowercase letters, numbers and hyphens. Its length is capped at 64 characters. XML tags are not permitted in it, and neither are reserved words. She rewrites it to stay within the allowed characters:

```yaml
name: workout-plan-builder
```

A later variant such as `workout-plan-builder-2` also meets the character rule, since digits are allowed. The field is required, so leaving it out is not an option.